**`authorization_response_iss_parameter_supported`**

`authorization_response_iss_parameter_supported` is the metadata value with which an authorization server announces that it returns `iss`, its issuer identifier, in authorization responses:

```json
"authorization_response_iss_parameter_supported": true
```

An authorization server used for Model Context Protocol (MCP) authorization should return `iss`. Returning it is a recommendation, but advertising it is a requirement once the server does so: a server that includes `iss` must publish this value.